**Did IG Group say anything about Anthropic as a vendor, separate from the product itself?**

Yes, Olga Pirog of IG Group spoke about Anthropic directly in Anthropic's case study. She said Anthropic stood out for its commitment to supporting IG Group through the Claude implementation, and that its teams even helped navigate difficult conversations with stakeholders and complex approval processes. Pirog, who leads IG Group's Data and AI transformation team, also stated that "Anthropic is the only generative AI company that delivered on time, all the time." That comparison with other companies is Pirog's own claim.